**Our pipeline only stops waiting on a Claude Managed Agents outcome when the evaluation comes back `satisfied`. Could that leave it hanging?**

It could, because `satisfied` is just one of four terminal results. In Claude Managed Agents (beta), an outcome is a goal you define for the agent, and `span.outcome_evaluation_end` reports that one evaluation cycle of it has completed. The results `max_iterations_reached`, `failed` and `interrupted` are terminal too, so a pipeline that ignores them is waiting for a cycle that isn't promised.

Keep waiting only on `needs_revision`. That result means another evaluation cycle follows. Treat the other four as the end of evaluation, and then branch on which one you received.